**Review comments on a retry rule for Claude Tag Bundle writes**

A pull request adds this Python helper to a tool that edits Bundles through the Claude Tag API, a beta for Claude Enterprise organizations only. The tool loops for as long as the helper returns `True`.

```python
def should_retry(status):
    return status == 503
```

**Comment 1: the loop can run forever.** For an organization that stores its data outside the US, a request that adds to a Bundle returns `503` on every try. Cap the attempts, and have the final message name this restriction as a possible cause. Requests that only remove are allowed for that organization.

**Comment 2: explain `remote_sessions_not_enabled`.** An organization that isn't enabled to run Claude's sessions in the cloud can get `403` with that code when it adds. It can still send removal-only requests, and the tool's output should say so.

**Comment 3: one response doesn't reveal every restriction.** When several restrictions describe an organization, only the first decides the answer. The order is:

1. Restricted compliance configuration, such as zero data retention
2. Use of a customer-managed encryption key (CMEK)
3. CMEK approved or not ruled out
4. Data stored outside the US
5. Not enabled for sessions in the cloud

An organization that matches both 4 and 5 therefore sees the `503` on adds.

**Comment 4: don't fall back to removing first.** A proposed recovery path removes entries and adds replacements later. Restricted organizations can't add repositories, plugins, credentials, or domain entries, so they might be unable to restore what was removed. Point operators to their Anthropic account team to learn what the organization can change.